**Checking the biomedical literature through Claude**

Is a finding novel, does it apply to the work at hand, and how was the experiment done? Claude can address questions like these from abstracts and full papers, pick out the key findings and point to particular papers worth closer reading. The collection it draws on spans millions of biomedical articles and clinical studies, reached through PubMed, a connector offered in Claude for Life Sciences.